**Reverse-tunnel hosts and Inference hooks**

Reverse-tunnel hosts, meaning ngrok and similar tunnel services, are unsupported as endpoints for Claude Enterprise Inference hooks, even for testing. Anthropic's network policy blocks them. The AI security server belongs on a domain the organization controls, at a publicly routable `https://` URL on port 443. It has to be reachable without redirects, since a redirect isn't followed and counts as a failure. Verdicts have to be returned with HTTP status 200.